StreamEvents, `GET /v1/sessions/{session_id}/events/stream`, opens a server-sent events (SSE) stream of a session's events in the Claude Managed Agents beta. It is one of two ways to read those events. The other is ListEvents, which a client polls and which returns paginated results:

```
GET /v1/sessions/{session_id}/events/stream
GET /v1/sessions/{session_id}/events
```

The Python and TypeScript SDK methods are `client.beta.sessions.events.stream` and `client.beta.sessions.events.list`. Go names the streaming method `client.Beta.Sessions.Events.StreamEvents`, not `Stream`. Raw HTTP calls need the header `anthropic-beta: managed-agents-2026-04-01`, which the SDKs add automatically.